Does a C# developer who moves from the Messages API to Claude Managed Agents (beta) still get language-specific reference material from Claude? Yes, and the same holds for Python, TypeScript, Go, Java, PHP, Ruby, and cURL. All eight are covered on both surfaces by one open-source Agent Skill for building with the Claude API, the `claude-api` skill.